**Annotated request: reading a Managed Agents update body line by line**

Consider a Claude Managed Agents agent whose stored `model` object is `{"id": "claude-opus-5-6", "effort": "high", "inference_geo": "us"}`. Here `effort` is the effort level, and `inference_geo` pins the geography that serves the agent's model requests. The agent also has a system prompt, a description, tools and skills. This update arrives:

```
POST /v1/agents/agent_abc123
{
  "name": "Release notes writer",
  "description": null,
  "skills": [],
  "model": {"id": "claude-opus-5-6"}
}
```

**`name`.** As one of the four scalar fields (`model`, `system`, `name`, `description`), it is overwritten with the supplied value. It can be changed but never cleared, and the same limit applies to `model`.

**`description: null`.** The description is erased. Among the scalars, only `description` and `system` can be cleared with `null`.

**`skills: []`.** All skills are removed, because array fields take the supplied value as a whole. Sending `null` would have had the same effect, and both spellings also work for `tools` and `mcp_servers`.

**`model`.** Two different things happen to the keys that are missing from the object:

- The effort level stays at `high`. An omitted `effort` is left alone while the model `id` is unchanged. Had the request named another `id`, effort would have reset to that model's default. No other key inside `model` gets this treatment.
- The `"us"` pin is gone. Everything in `model` apart from `effort` is replaced with the object, so an absent `inference_geo` clears the pin. Keeping it requires repeating `"inference_geo": "us"`.

**What the body never mentions.** The fields `system`, `tools` and `mcp_servers` are absent, so the agent keeps their stored values.